**Q: Our servers reach the internet through a forward proxy. Is that accounted for with MCP tunnels in Claude Enterprise, or do hostnames and ports cover the whole network story?**

Forward proxy settings are part of it. The network requirements for an MCP tunnel install in Claude Enterprise concern three things: hostnames, ports, and forward proxy settings. Go through all three against Anthropic's published requirements when you plan the install. Also check one organization-level control. Your organization's IP allowlist applies to connect tokens, so an install that uses a connect token needs an allowlist entry. The allowlist doesn't limit where a research preview tunnel's token works, so review it when you move off the research preview.